**`cache_read_input_tokens` dropped to zero on my Claude API calls. What are my options for pinpointing the spot?**

The usage fields show that the cached prefix broke, but not where. You have two ways to locate it. The first is manual: log the full JSON bodies of consecutive requests and diff neighboring pairs to find the first divergence in the part that should be identical. The second is cache diagnostics, an opt-in feature that performs the comparison server-side and reports where two requests diverged, with no payload logging on your end. You opt in by sending a `diagnostics` object on every request. Cache diagnostics isn't offered on every platform, so if yours lacks it, diff the payloads.